Rosalind is starting a Model Context Protocol (MCP) server for a veterinary clinic's scheduling system. Her whiteboard holds a dozen features, and she can't tell how to sort them. Some should run when Claude thinks they are needed, some when her code wants data, and some when a receptionist clicks something.

That split matches how an MCP server is organized. It has three core primitives, or building blocks: tools, resources and prompts. A different part of the application stack controls each one. The model controls tools, the application code controls resources, and the user controls prompts.

Rosalind can go down her list and ask who makes the decision for each feature. Where Claude decides, she builds a tool. Where her app decides, she builds a resource. Where the receptionist decides, she builds a prompt.